**Having metrics ready before a weekly meeting**

A team with a weekly product sync can avoid the last-minute scramble for numbers by having the metrics pull run on a schedule. If the workflow is set for Monday morning, the summary from the analytics dashboards is waiting ahead of the meeting. In Claude in Chrome, the browser extension offered to users on paid plans, the control for this is the clock icon found in the extension panel.